Ten minutes before a client arrives, a senior partner wants to skip the rows of numbers about the family's private holdings and see only what needs her attention.

The alts-brief skill in Anthropic's Claude for Financial Advisors plugin puts that material in Step 4, its flags, which the skill calls "the point of the brief." There are five:

1. Cash needed for upcoming capital calls.
2. Alternatives as a percentage of the household against the IPS (investment policy statement) target.
3. Concentration in a single manager, strategy or vintage year.
4. Unfunded concentration, meaning which fund holds the most remaining unfunded commitment.
5. Stale as-of data.

The flags sit below the position table because they cite its rows, and they have their own heading so an advisor short on time can go straight to them.